**I wrote `if event.get("user_profile_id"):` in my Python checker for Access Transparency events. Reviewer flagged it. What's wrong with that?**

Two things. The truthiness test discards an empty string, and it accepts values that should be refused. In Anthropic's transparency log (beta), an optional leaf field such as `user_profile_id` enters the leaf whenever the Activity Feed event carries a string for it, the empty string included, and it enters unchanged. An omitted or `null` value produces no key. Any other JSON value, such as a number, boolean, array, or object, means the verifier must reject the event.

```python
value = event.get("user_profile_id")
if isinstance(value, str):
    leaf["user_profile_id"] = value
elif value is not None:
    raise ValueError("reject event: optional field is not a string or null")
```